Picture a developer on self-hosted Claude Managed Agents who signs in as herself and schedules a nightly agent run that relies on a coworker's skill. The server stores the schedule, yet it refuses the run every night. The same happens with a coworker's subagent or memory store. The reason lies in how the scheduled deployment was created: with a person's sign-in, runs act as that person and have only the default access of the `user` role.